**How to set up a rubric with the hiring-screener skill**

The hiring-screener skill in Anthropic's Small Business plugin scores candidates against a rubric, the list of what a job requires. These steps follow its instructions to Claude.

1. **Find the best starting point.** Check first whether the `job-post-builder` skill has run, because it creates the post, the structured interview guide and an agreed scoring rubric together. Failing that, extract each stated requirement, responsibility and preference from the job post and show the list back for correction. Only when no post exists should the rubric be built with the owner, which takes fifteen minutes of questions.

2. **Limit the must-haves.** These are the items whose absence disqualifies a candidate. Keep the list short and honest, at three or four, such as the license the work legally requires, a clean driving record for a driving role, or availability for the actual shift. The skill warns that a nice-to-have mislabeled as a must-have shrinks the field for no reason and disproportionately screens out good candidates from non-traditional paths.

3. **Draw out the trade-off.** The should-have criteria produce the ranking, so they need weights. The owner is making the trade-off either way, and the skill has Claude force it into the open with a direct question: "If one candidate has five years of commercial rooftop work and no supervisory experience, and another has two years plus three years leading a crew — who do you want in the room?" According to the skill, the answer sets the weights faster than any abstract discussion.

4. **Assign the numbers.** Should-have weights total 100, and no single criterion may exceed 40. Above that cap, the skill says, the rubric is really a one-question screen and everything else is decoration.